Tax season has arrived, and an accountant preparing a client's return asks one thing first: how much did the business gain on its crypto during the year? In TRES Finance, a blockchain accounting product, the answer is in the Realized Gains & Losses report. The TRES Finance Report Catalog calls it "The go-to report for tax and capital gains."

Its API type is `EXTENDED_RAW_TRANSACTIONS`, and the export has four tabs: Summary Per Asset, Summary Per Year, Summary per Tx Activity and raw_data. The accountant should open Summary Per Year, which gives annual totals at a glance. The catalog also lists capital gains reconciliation, done by summing per asset per year, among the report's uses.